An instructor preparing a corporate finance course wants to know whether a ready-made tool for Claude covers the whole syllabus on reading company accounts, or only profit measures.

The analyzing-financial-statements skill, a custom skill in Anthropic's claude-cookbooks repository, both calculates and interprets six categories of measures. Five of them are families of ratios: profitability, liquidity, leverage, efficiency and valuation. The sixth is per-share metrics. Each category names its members; for example, ROE sits under profitability, the quick ratio under liquidity, debt-to-equity under leverage, inventory turnover under efficiency, P/E under valuation and EPS under per-share metrics. The instructor can line up lesson units against those six headings, and can either name particular ratios in a request or use "all" for a comprehensive analysis.